An IT specialist at a contract research organization is setting up a workstation for the protocol writers. He needs to know what must be in place before the assistant can begin looking up earlier studies.

The writers use the Clinical Trial Protocol skill, a Claude Code skill in Anthropic's GitHub repository anthropics/healthcare. Its research step, Step 1, lists two prerequisites. The required file is:

```
waypoints/intervention_metadata.json
```

The required tool is the ClinicalTrials.gov MCP Server.

The file matters because the step opens by reading it for details such as the intervention's name, type and indication. The server fits the step's purpose, which includes researching similar clinical trials. The specialist confirms that the file exists and that the ClinicalTrials.gov MCP Server is available before the writers start Step 1.